`filename` on a `ProjectFile`, the binary file object that the Claude Compliance API's List project attachments endpoint returns, is the display name of the file, for example `document.pdf`. Its content depends on the project. If the project's `is_coordinated` is true, `filename` holds the file's path from the project's root. The endpoint is `GET /v1/compliance/apps/projects/{project_id}/attachments`.